**Can I start a Claude Managed Agents session bare, then mount whichever GitHub repo has the right skills once I know what the user wants?**

That design won't deliver the skills. Repository skills are the skill directories under a repo's root `.claude/skills`, and Managed Agents (beta) scans for them only in repositories that are mounted when the session starts. A repository added to a session that is already running is not scanned, so its `.claude/skills` content is not loaded. Decide which repository you need first, then start a session with it mounted as a `github_repository` resource. The session must use a cloud sandbox, because self-hosted sandboxes don't support that resource. Mount only repositories you trust, since their skills load as agent instructions without review.